**Questions and answers about "AI Fluency for pK–12 educators"**

*Where is the course found?*
It is on Claude Academy, in the Claude for K-12 collection, where it is listed first under "Start here."

*What does it teach?*
The course uses the 4D Framework to help pK-12 educators gain practical AI fluency. Its emphasis is on supporting student learning while educators remain true to their mission and values.

*Who helped make it?*
Teach For America was the partner in creating this course.

*How much time does it require?*
Plan on about 3 hours. There are 10 lessons, plus 1 quiz.

*Is this the course with the workshop kit?*
No. The ready-to-run workshop kit belongs to a different Claude Academy course, "AI Fluency for pK-12 Train the Trainer," which prepares pK–12 educators to lead AI fluency training for their colleagues. That kit is also grounded in the 4D Framework.

*Which of the two is shorter?*
"AI Fluency for pK-12 Train the Trainer" is the shorter one, with 4 lessons taking about 45 minutes, compared with about 3 hours for "AI Fluency for pK–12 educators."